After a Claude Enterprise organization removes a Connector (a remote MCP server it had added), a lookup of that Connector's ID through the Claude API yields a `404` response instead of a record. This is how the Get Connector endpoint, `GET /v1/organizations/connectors/{connector_id}`, treats removed connectors. It belongs to the Connectors API, a beta that is exclusive to Claude Enterprise and excludes both Claude Platform (Claude Console) organizations and organizations where HIPAA readiness is enabled.